**New to the Commercial Legal plugin. How does it learn the way our team handles contracts? Do I have to write all of that up myself first?**

The plugin includes a skill that gathers this by interviewing you. Run `/cold-start-interview` in Claude Cowork, and it conducts an interview to learn your commercial contracts practice, then writes your team practice profile, a record of how your team works. So you answer questions, and the skill does the writing. It is one of the commercial-contracting skills that ship with the Commercial Legal plugin, alongside `/review`, which checks a vendor agreement, NDA or SaaS subscription against your playbook, and `/stakeholder-summary`, which turns a review into a summary for business readers.